Viktor administers servers and keeps config files symlinked across several directories. Claude Code edited a few of them. He ran `/rewind`, chose **Restore code**, and saw `Restored the code, but skipped N files` with a 2 in place of N. Both files still show Claude's edits.

Claude Code skips any tracked path that is a symlink or a hard link when restoring. This holds for **Restore code** and for **Restore code and conversation**. The skipped files keep their current contents. Links are one of several possible reasons for a skip, and in Viktor's case both paths are symlinks.

He has two ways to undo the session's changes to them: ask Claude to reverse the edit, or open each file and edit it himself.